**Q: Am I correct that Anthropic says it has a policy against training models on the feedback it gathers from Claude Code? And what other protections does it claim?**

Correct. In the README of the anthropics/claude-code repository, Anthropic says that it has implemented several safeguards to protect user data. The ones it names are limited retention periods for sensitive information, restricted access to user session data, and "clear policies against using feedback for model training." The README introduces these with the word "including" and sends readers elsewhere for full details: Anthropic's Commercial Terms of Service (https://www.anthropic.com/legal/commercial-terms) and its Privacy Policy (https://www.anthropic.com/legal/privacy).